Editing the old configuration files isn't always enough to roll back self-hosted Claude Managed Agents safely. Your firewall or identity provider may need to uphold per-environment host lists and adjusted role permissions, because the old server pays no attention to them. PgBouncer, at version 1.26 or newer, may need to come out of transaction mode to avoid a stall. These tasks apply when the release you return to is 0.18.0 or earlier.